Steering many agents at once depends on knowing which ones are finished, which are still at work and which are waiting for the user. Claude Code shows these states at a glance in agent view, introduced by Anthropic on May 11, 2026. From there a user can also start new agents, background them, and step in only when Claude needs input.